API-based distribution of Agent Skills runs through the Skills API, which offers endpoints to upload a Skill, version it and manage it. The unit of distribution is the workspace, so all workspace members can use a Skill once it has been uploaded. One exception applies: on Claude Models on Google Cloud (Anthropic managed), sharing works differently, and the workspace-wide rule should not be assumed there.